An accountant receives an estimated tax figure from a client who runs a mobile bike repair shop, and she needs to know what was taken for granted before she can trust it. If the client used the tax-prep skill in Anthropic's small-business plugin, those inputs should be on the page. The skill tells Claude not to hide an assumption. Tax bracket, business type, excluded state taxes and deductions not applied are all listed "so the accountant has the levers" to adjust the result. The quarterly estimate comes with its due date and a full assumptions table. The skill's own example, for a business called Okonkwo Mechanical, shows the style: "Assumes a 22% bracket and sole proprietorship — confirm both with your accountant." The accountant can check each listed item against what she knows of her client.